A genealogy service emails "Your family report is ready" each time its research agent stops. Some customers receive that email right after pressing Cancel, with a half-built tree attached.

The service runs on Claude Managed Agents with async tools (beta, header `managed-agents-2026-04-01`), in which the agent makes its tool calls from scripts. A thread there goes idle with the `end_turn` stop reason in two situations. In one, the agent is waiting, no script is open, and nothing is left for it to read. In the other, you interrupted the agent.

Since the Cancel button sends an interrupt, both paths end with the same stop reason. The backend should record when it interrupts, and send the email only for an `end_turn` that didn't follow one of its own interrupts.